**An analyzer proposal that touches the harness**

Say the analyzer subagent in `/claude-api hillclimb` suggests an edit, and the edit lands in a file listed in `_state.json.harness_paths`. The next eval run for the Claude-powered app stops, just as it would after an accidental edit, because the scaffold's harness-integrity gate sees a different hash. The right move is to show the user the diff and wait for their OK. Clearing the block from an unattended round is not allowed: only the user runs `--approve-harness`.